"What does AI know about me?", a Claude Academy video tutorial, sorts the information a person shares with an AI by how long it lasts and how far it goes. Some of it lasts only for the length of the conversation. Another portion persists inside the product. A little of it could reach further than that.